Claude Sonnet 5.5 tends to add tests, documentation, and small supporting files when coding, even if nobody asked for them. The additions fit the repository's conventions. They appear at every effort level (effort being the main control for how much the model thinks) and become more common at higher effort. The requested change itself stays close to what was asked.